**Q: I'd rather have MCP events pushed to me than poll for them. Can I just run `mcp-inspector --cli` with `--method events/stream`?**

No. Each MCP Inspector CLI run connects, invokes the one request named by `--method`, prints the result and exits. Push delivery, `events/stream`, is a long-lived subscription, so it isn't one of the CLI's one-shot methods. Use `mcpdo events/stream` instead. mcpdo is the connection client that connects once and keeps the connection open between commands.

The Inspector CLI still covers `events/list` and `events/poll`, where each poll is a single request. Events come from the `io.modelcontextprotocol/events` extension, which exists only on the 2026-07-28 protocol and later, so those two methods need `--protocol-era modern` or a catalog entry with `protocolEra: "modern"`.